**To cut down on token requests, can all sessions on our self-hosted Claude Managed Agents server share one gateway token? Ours currently carry the user's name.**

Not while the tokens name a user. With the `oauth_exchange` supplier, your assertion callback controls sharing through the `reuse` field. It answers with status `200` and a body like this:

```json
{ "assertion": "<signed JWT>", "reuse": "session" }
```

With `session`, the default, only the session in the request can use the token, which suits a token that names one user. With `deployment`, sessions share the token. Return `deployment` only for a token that names your organization and no person. Keep `session` for your current tokens, since sharing would let other sessions call the model gateway with a token naming someone else.